`ant apply` is the CLI command that syncs file definitions of Claude Managed Agents resources to the platform. The recommended practice is to define agents and environments (templates for container provisioning) as files under version control and then sync them with this command. A person can run it by hand, or a CI pipeline can run it.

```bash
ant apply
```